# Briefing: the limits of each check in Anthropic's pptx skill

**Subject.** The pptx skill in Anthropic's anthropics/skills repository makes three rounds of quality assurance mandatory for a PowerPoint deck that Claude produces: content QA, file QA and visual QA. Its warnings show why a single successful check is insufficient.

**Other tools accept files that PowerPoint rejects.** According to the skill, pptxgenjs, the npm library it uses to create new decks, emits chart XML that PowerPoint refuses to open. Those same decks open in python-pptx, render in LibreOffice and pass the XSD, the XML schema. The skill's validator includes chart checks:

```bash
python scripts/office/validate.py output.pptx
```

Every failure it reports names its fix. The fix belongs in the generator, followed by a rebuild.

**The validator has gaps too.** The skill states that "A pass is not proof of a valid file." A chart element repeated past its limit passes validation although PowerPoint repairs it. Animations need separate attention. Removing an animated shape from a template slide requires removing the slide's `<p:timing>` element, which takes the slide's animations with it. Otherwise PowerPoint offers to repair the deck.

**The author's eye is biased.** After staring at the generating code, a reviewer tends to see what was expected rather than what rendered. The skill therefore says to convert the slides to images and inspect every one fresh, noting that a subagent works well if one is available. Overflowing or cut-off text comes first, as the most common defect and one that users always see. Where the previewer renders a font unreliably, the ~10% slack left in the container is to be trusted over the apparent fit.

**When to stop.** A first render usually shows a few real issues like overlaps, overflow and misalignment. The instruction is to fix those, re-render only the changed slides, and stop.